The Illinois bands file `legal-clinic/references/plausibility-bands/IL.md`, in Anthropic's Claude for Law School Clinics plugin, says that computation-of-time rules apply to every deadline entry. For Illinois courts it points to 735 ILCS 5/1-109 on computation of time, Supreme Court Rule 12 on service-method extensions, and the local rules of the circuit court handling the matter. For federal courts it points to FRCP 6(a) and FRCP 6(d).